**Every quarter I'm asked to brief management on Claude Code. Is the analytics data meant to be exported for that sort of thing, or is it only for engineers?**

Management reporting is one of its intended uses. Data exported from the Claude Code Analytics API can be turned into executive dashboards and into reports for management teams. The same metrics serve a second purpose: justifying Claude Code adoption inside the company and making the case to expand it. You can draw on sessions, lines of code, commits, pull requests, tool acceptance rates, and token usage with estimated costs by Claude model. Each request returns a single day, so a quarterly report means collecting each date separately, using Admin API credentials.